`AnthropicError` is thrown by `@anthropic-ai/sdk` v1, the TypeScript SDK for the Claude API, when `ANTHROPIC_PROFILE` points at a profile that is missing. It comes on the client's first request. In v0 the same setting caused no failure, since the absent profile was skipped. A call to `loadConfig()` with no argument throws the identical error, and it resolves credentials in the order that the client uses.